A Python assistant that helps small shops build websites halts whenever its history is summarized, because the developer asked for a stop at that point but never wrote the resume step.

With threshold compaction in the Claude Messages API (beta), a `compact_20260112` edit with `pause_after_compaction` set to `True` returns the stop reason `compaction` and only a `compaction` block containing the summary. To continue, append that content as an assistant turn and call the API again with the beta header and the edit, shown here for Claude Opus 5.6:

```python
if response.stop_reason == "compaction":
    messages.append({"role": "assistant", "content": response.content})
    response = client.beta.messages.create(
        betas=["compact-2026-01-12"],
        model="claude-opus-5-6",
        max_tokens=16000,
        messages=messages,
        context_management={"edits": [{"type": "compact_20260112"}]},
    )
```

This check covers only the `compaction` stop reason. It misses a pause where safeguards blocked the summary, which arrives as `refusal`.